Priya, a platform engineer, already manages her company's Anthropic organization from Terraform files. She now wants her configuration to know who belongs to that organization, without typing the names in by hand.

The Anthropic Terraform provider has a data source for this, called `anthropic_organization_users`. A data source is a Terraform block that reads existing information. This one returns the users of an Anthropic organization in `items`, a read-only attributes list, so Priya can read the entries but cannot set them.

```hcl
data "anthropic_organization_users" "everyone" {}
```

The provider lives in the GitHub repository anthropics/terraform-provider-anthropic. `terraform init` installs it from the Terraform Registry for any configuration that uses `source = "anthropics/anthropic"`, the only official source address. The provider is in public beta, and breaking changes may require Priya to update her configuration as development continues.